**I changed my computer use agent from Claude Opus 5 to Claude Opus 5.6 and got "does not support tool types". Did this model lose computer use?**

Claude Opus 5.6 supports computer use, but through a toolset named `computer_toolset_20260801`. Every earlier version of the tool, `computer_20251124` and `computer_20250124` among them, causes a 400 error on this model. On the Claude API, you can recognize the failure by a message that begins like this:

```text
'claude-opus-5-6' does not support tool types:
```

The message also names the type that was rejected, which tells you which entry in your `tools` list to replace with the toolset. Your agent loop needs updates for the toolset too.